**The error says `resources` aren't supported but won't tell me which one it dislikes. How do I work out the culprit on a self-hosted environment?**

Look for any resource of type `file` or `github_repository`. In Claude Managed Agents (beta), a session on a self-hosted environment, where tools run on your own infrastructure, accepts `memory_store` resources and nothing else. Including either of the other two types gets the session rejected with a 400 error, and the wording is generic:

```text
Environment env_... is a self-hosted environment. `resources` are not supported with self-hosted environments.
```

Despite that phrasing, memory stores can stay. Remove the `file` and `github_repository` entries. The same restriction covers scheduled deployments that target a self-hosted environment, so check those as well.